**Q: I've been telling colleagues that Claude for M365 usage data can never include file names or paths because they get scrubbed. Is that accurate?**

That overstates it. Before Claude for M365 sends a usage event, it strips the fields known to hold file names, file paths, error text, and the names of your connectors and their tools. The filter works by matching field names, however. If such text appears in a field the filter does not name, it is not removed.

There is a second qualification. Events that load an Excel workbook or a PowerPoint presentation include a hash of the file's path or address, and that hash is unsalted.